`setup`, `tunnel-client`, and `mcp-proxy` each open outbound connections to a different place in a Claude Enterprise MCP tunnel deployment. The setup component, `setup`, calls `api.anthropic.com`. The tunnel client, `tunnel-client`, holds long-lived connections to Anthropic's relay hostnames, `elm.relay.anthropic.com` and `maple.relay.anthropic.com`. The stack's proxy, `mcp-proxy`, reaches your own MCP servers. Apart from outbound access, the stack depends on DNS. Inbound firewall rules are not part of its requirements.